**JWT validation settings for Okta tokens from Claude Desktop**

JWT validation is the check an LLM gateway runs on the per-user token that Claude Desktop sends with every request under single sign-on. With Okta as the identity provider, it takes three values:

* **JWKS URL**: `https://YOUR_ORG.okta.com/oauth2/v1/keys`. For a custom authorization server, use the `jwks_uri` value from that server's metadata document instead.
* **Audience**: the client ID of the Okta application.
* **Issuer**: the same **Issuer URL** that you enter in Claude Desktop.

The audience is required, because it restricts the gateway to tokens issued for this one application.